# Decision guide: update a service account's workspace role, or add the account?

Two Claude API calls can set the role of a service account in a workspace. The right choice depends on the kind of membership involved and on whether anything is archived.

**Is the membership explicit?** If so, use Update Service Account Workspace Member, which changes a service account's role in a workspace:

```
POST /v1/organizations/workspaces/{workspace_id}/service_accounts/{service_account_id}
```

It needs an OAuth access token with the `org:admin` scope and does not accept Admin API keys.

**Is it the implicit default-workspace membership?** A service account can belong to the default workspace implicitly, without having been added there explicitly. The update endpoint handles explicit memberships only, so it cannot set a role on this one. Add the service account explicitly instead:

```
POST /workspaces/{workspace_id}/service_accounts
```

**Has the workspace been archived?** Then the update call is not an option. It returns HTTP 400 for an archived workspace.

**Has the service account been archived?** An archived service account cannot be updated, and the update endpoint rejects a request to change its role.

| Situation | Outcome or action |
|---|---|
| Explicit membership, nothing archived | Call the update endpoint |
| Implicit default-workspace membership | Add the account explicitly |
| Workspace archived | Update returns 400 |
| Service account archived | Update is rejected |

The two paths differ at the end. The update path finishes with the service account's ID, while the path for adding an account stops at `service_accounts`.